A save-a-fact tool, meaning a tool the agent itself calls to store a memory, is the wrong design for a latency-sensitive commerce agent, according to Anthropic's "A guide to the anatomy of effective commerce agents" (September 2, 2026). Every save becomes a tool call inside a user-facing turn. Unless the whole store is already in context, a save also needs a read first in order to update or dedupe, and that read is a round of its own. The tool adds one more decision to every turn as well, and in Anthropic's evals that competition for attention showed up as missed memories.